**Code review: an agent update that trims tools (Claude Managed Agents beta, Python)**

The change under review restricts an existing support agent that has a built-in toolset, a custom tool named `lookup_order` and an MCP server. The update sends this `tools` array:

```python
tools = [
    {
        "type": "agent_toolset_20260401",
        "configs": [
            {"name": "web_fetch", "enabled": True,
             "allowed_domains": ["help.example.com"],
             "permission_policy": {"type": "auto"}},
        ],
    },
]
```

**Comment 1: the other tools are still on.** This toolset enables all eight built-in tools unless told otherwise. That includes `bash`, which runs any command, requests to allowed hosts among them, along with `write` and `edit` for changing sandbox files, `read`, `glob` and `grep` for reading them, and `web_search`, which like `web_fetch` works through Anthropic's servers. Disable the default and list what the agent needs:

```python
{
    "type": "agent_toolset_20260401",
    "default_config": {
        "enabled": False,
        "permission_policy": {"type": "always_ask"},
    },
    "configs": [
        {"name": "read", "enabled": True,
         "permission_policy": {"type": "always_allow"}},
        {"name": "write", "enabled": True,
         "permission_policy": {"type": "auto"}},
        {"name": "web_fetch", "enabled": True,
         "allowed_domains": ["help.example.com"],
         "permission_policy": {"type": "auto"}},
    ],
}
```

The `always_ask` default matters for future edits: if someone enables another tool and gives it no policy, its calls are held for approval.

**Comment 2: entries are missing.** An agent update overwrites the whole `tools` array. As written, it removes `lookup_order` and the MCP toolset. Include every entry that should survive.

**Comment 3: restrict the MCP toolset when you add it back.** By default it enables every tool the server exposes. Set its `default_config.enabled` to `false` (`False` in Python) and enable tools by name, so additions on the server side stay off. If the agent never uses this server, remove it.

**Comment 4: scope.** Only sessions created after the update get these tools. Sessions that already exist are unchanged by it.